The Uber plugin for Claude gives fare estimates between two locations in the United States, and its listing in the Claude marketplace ties the accuracy of the price to what the user supplies. According to that listing, users ensure accurate pricing by providing a precise pickup location and a precise dropoff location.